If a developer's organization covers its product's Claude calls and sends them with its own credentials, no outside person has anything to approve, so no OAuth registration is required. That changes once end users should log in with their Claude accounts, or once customers should take over the usage cost through their Claude organizations. Those features, Signing in with Claude and Linked billing, depend on a person approving what the product asks for. They call for a Claude Platform OAuth app, which belongs to a beta service whose behavior can still change.